Two separate checks apply to replayed reasoning on Claude API models with preserved thinking, such as Claude Fable 5.2. One requires the conversation before a `thinking` block to match; the other decides whether the current model can read the block at all. Losses from the second check call for a routing recommendation, so a migration report lists them away from the table of causes, together with the turns affected. The result that identifies those conversations is `model_binding_mismatch`.